**How to recover when Microsoft Foundry rejects a Claude Code request**

Claude Code reports both a 401 and a 403 from Microsoft Foundry with one error, which starts with `Microsoft Foundry authentication failed`. Two situations produce it: Foundry rejected the Azure credential sent with the request, or the identity behind that credential has no access to the Foundry resource.

**Step 1: Read the hint.** After the fixed opening phrase comes an action hint whose text depends on how you are set up. If it says credentials are managed by this environment, skip the remaining steps. The app that started Claude Code owns the credential, and your options are to retry or to contact your administrator.

**Step 2: Refresh the credential you configured.** The action depends on its type.

| Credential | Action |
| :- | :- |
| `ANTHROPIC_FOUNDRY_API_KEY` | Rotate the key |
| `ANTHROPIC_FOUNDRY_AUTH_TOKEN` | Mint a fresh token |
| Default Microsoft Entra credential chain | Run `az login` so the chain can sign in again |

```bash
az login
```

Retry the request afterward.

**Step 3: Check access.** A current credential points to the second situation. Look at your Azure RBAC (role-based access control) configuration and confirm that the identity has access to the Foundry resource.

**If you see a different message.** Claude Code versions before v2.1.273 showed `Please run /login` or `Failed to authenticate` for a Foundry 401 or 403. Those generic messages can't refresh Azure credentials. A 403 from Google Cloud's Agent Platform produced the same generic text on those versions.